The tracing dashboard at an online-furniture retailer shows checkout and search traffic but nothing from the agent that resizes product photos. The agent's containers sit behind a tight firewall, and tracing was initialized only in the web application.

Both details matter for a Claude Managed Agents (beta) self-hosted sandbox. OpenTelemetry spans for tools that run in the sandbox are produced by the SDK environment worker (Python, TypeScript or Go), not by the API, and two prerequisites apply:

1. A tracer provider must be registered in the worker's own process. One registered in the web application doesn't count.
2. The sandbox must be able to reach the tracing backend. In a self-hosted environment, egress is whatever the retailer's VPC or firewall allows.

With both in place, tool spans arrive under one `anthropic.environment.work` span per work item.